Next Tuesday, the outbound gateway at a ferry operator switches to a new certificate authority. The developer responsible for Claude's connection to the timetable service has the current authority baked into custom container images, and he wants to know when to swap it.

The Claude Enterprise MCP tunnel stack handles a forward proxy CA change with two rounds of building, each repeating the five steps that add the forward proxy's CA to the images.

**Before Tuesday:** He puts the old and the new certificate together in `forward-proxy-ca.crt`, rebuilds the images, pins the digests, and applies the change. This overlap is the only time that the file holds two CAs.

**After the switch:** He removes the old certificate so that only the new one remains, then builds, pins the digests, and applies once more.